Nine is the number to stay within when a remote MCP server asks the person in a Claude chat conversation for input step by step during one tool call. A tenth cycle of `input_required` result and answering call can make the tool call fail. Returning an `input_required` result with no `inputRequests` and no upload targets also spends a cycle, since Claude calls again at once. Each cycle is a round, and the cap is the rounds-per-tool-call limit of MCP elicitation on specification version 2026-07-28.